**Q: If I ask Claude "what filings are due" with the corporate-legal plugin installed, that's the kind of request the entity-compliance skill is meant for, right?**

Yes. That exact phrase appears in the description of the entity-compliance skill, which belongs to the corporate-legal plugin in Anthropic's anthropics/claude-for-legal repository. The description says to use the skill when a user says any of seven phrases: "entity compliance", "filing deadlines", "annual reports due", "entity tracker", "what filings are due", "entity health", or "good standing". All of them point to the skill's job, which is keeping a YAML tracker of filing deadlines for each entity and jurisdiction and showing what falls due in the next 30/60/90 days.